**My workload doesn't match any textbook pattern**

*Some of our requests fan out widely, others make a single call. I can't tell on paper whether programmatic tool calling pays off. How do I settle it?*

Measure it on your own traffic. Programmatic tool calling lets Claude call tools from code in the code execution container, and a tool's `allowed_callers` field is what enables it for that. Take a representative sample of requests, run it once with `allowed_callers` and once without, and compare billed input tokens. Do this before enabling the feature broadly. The test matters because the feature trades a small fixed overhead for savings on tool-result tokens and round trips, and the balance depends on workload shape.